Hana is fixing a date-picker bug in the Code tab of the Claude Desktop app, where each conversation with Claude Code is a session. While Claude reads through her files, she wonders what happens to unrelated problems it runs into, such as a stale helper function two folders away. She doesn't want the bug fix to swell into a cleanup job without her say.

In the Code tab, Claude raises such work as a suggestion in the chat when it spots something worth fixing outside the task at hand. The decision then sits with Hana. If she wants the work done, she picks where it happens: in a separate session, or in the session she already has open. For the stale helper she chooses a separate session and keeps her current conversation on the date picker.